Kwame is building his own Model Context Protocol (MCP) client for a video editing studio. His client starts a local server program, and now he needs to know where to put outgoing messages and where to look for incoming ones. His first draft only reads immediately after it has sent something.

With the MCP stdio transport, the channel that carries JSON messages over standard input and output streams, the directions are fixed. The client sends messages to the server by writing to the server's `stdin`. The server sends messages back by writing to `stdout`.

His read-after-send draft misses one property: either the server or the client can send a message at any time. A message may appear on `stdout` that his client did not just ask for. All of this works only when client and server run on the same machine.